To find customer complaints in Gmail, searching only for `refund cancel unhappy` is too narrow, since customers don't use standard complaint keywords. A fuller seed list of search phrases, with wording such as "took forever" and "never again," is kept in a file named `sources.md`. Claude is directed to use that whole list, not the short set of terms, by the review-reputation skill of Anthropic's Small Business plugin.